A magazine's managing editor has approved an illustrator's fee for a cover and wants it on record. She hesitates to type a sentence beginning with "pay" into Claude, because she is not ready for money to move.

With the Wingspan plugin for Claude, such a request goes to the `creating-draft-payables` component. It creates draft payables in Wingspan, which are new payment obligations to contractors, and nothing is paid. The component is meant for requests such as "log a payment", "pay [name] $500 for [work]" and "record these payments", so even the wording with "pay" produces a draft payable and not a payment. The editor can fill in the illustrator's name, the amount and the cover work. The plugin also gives a preview before anything is written.